Whether a Claude plugin install is tied to an account or to a computer depends on where it was made. For a machine-level install at user, project, or local scope, use Claude Code: run `claude plugin install`, or type `/plugin` during a session. For an install that chat and Cowork read from your claude.ai account, within your current organization, open the plugins page (claude.ai/customize/plugins) on the web or in the desktop app.